# Reading federated credential errors in a Claude Tag thread

Claude Tag's federated agent access connects Claude to a gateway, AWS role, Google Cloud identity, or authorization server. A request that can't be sent with a federated credential fails with an HTTP status and a one-line reason, which Claude usually quotes in the thread.

| Status and reason | Meaning | Names the connection? |
| :- | :- | :- |
| 403, begins "request blocked" | Refused on purpose; retrying won't help | It can |
| 502, begins "injection failed" | Usually AWS, Google Cloud, or your authorization server refused the token exchange | It can |
| 503 | Temporary | No, for both 503 reasons |

A named connection appears in parentheses, as in `("gateway.example.com")`. The name can be absent from 403 and 502 reasons too, for example in a channel where Claude has channel-only access.

Some statuses don't originate in this layer at all. When your gateway or the cloud API itself responds, that response reaches Claude unchanged, so the thread shows whichever status the other side chose.

One 403 has two interchangeable wordings:

```
request blocked: federated connections work only in agent sessions
request blocked: this credential only works in channel sessions, not personal ones
```

The first is how the reason starts, and more text can follow it. Either form means that the request came from a personal session, such as a direct message with `@Claude`. Repeating it there gets the same refusal; make the request from a channel where the connection applies.